Fatima runs the platform team at a retailer. Her LLM gateway sits in front of Amazon Bedrock, and she has just pointed it at a new region. Staff who connect Claude in Word through it now can't get past sign-in, because no models turn up.

The deployment is the Claude for M365 add-in with `gateway_api_format: bedrock`. With that format, or with `gateway_api_format: vertex` for Google Cloud Vertex AI, the add-in sends test requests to its built-in models. It fails to find Claude models when none of those built-in models responds. On a gateway, sign-in then usually stops at an "Enter model name" screen.

The thing to check is where the gateway sends traffic. Fatima's team should confirm that it routes to a region or project with Claude models enabled, starting with the newly chosen Bedrock region.